**Reference note: `depl_`, `drun_` and `session_id` in Claude Managed Agents**

Scheduled work in Claude Managed Agents (beta) involves three identifiers, and each one names a different object.

| Identifier | What it names |
| --- | --- |
| `depl_...` | A scheduled deployment, which runs an agent on a recurring cron schedule |
| `drun_...` | A `deployment_run` record, written for one trigger attempt |
| `session_id` | The session that a firing created |

One deployment accumulates many run records, because each trigger attempt writes one, whether the cron schedule or a manual call caused it. A run record is not itself a session. It carries the `session_id` when a session was created, and an `error.type` otherwise.

The identifier you hold decides which endpoint to call. Starting from a deployment ID, use ListDeploymentRuns, passing the ID as a query parameter:

```http
GET /v1/deployment_runs?deployment_id=<depl_ id>
anthropic-version: 2026-10-21
anthropic-beta: managed-agents-2026-04-01
x-api-key: <key>
```

The response is paginated, so a complete history may take several requests. Appending `has_error=true` narrows the list to failures.

Starting from a run ID, use GetDeploymentRun with the same headers:

```http
GET /v1/deployment_runs/{deployment_run_id}
```

Webhook handlers have such an ID available: a `deployment_run.*` event supplies it as `data.deployment_run_id`.

In the Python SDK these two operations are `client.beta.deployment_runs.list` and `client.beta.deployment_runs.retrieve`. TypeScript spells the resource `deploymentRuns`. The SDK adds the beta header to these calls automatically.